Claude Science, the set of plugins and interactive viewers for research in Claude, may not be able to reach a website or database immediately after setup. The first remedy has two parts: wait a few minutes, then start a new chat. If Claude still can't reach the site or database after that, the Claude Science Troubleshooting page is the next place to look.